Any protected health information (PHI) in the input notes passes into the extracted records, so Anthropic's guidance is to delete the run directory once a run finishes and to keep it off shared storage unless explicitly instructed otherwise. This applies to clinical-note-extract, a skill in the experimental Claude for Healthcare plugin. Its README names `records.json` as the file holding that PHI and regards the run directory beneath `~/.claude/data/healthcare/clinical-note-extract/` as local working state.